Lena, a valuation analyst, has to defend a 7.0x exit multiple. Public trading figures only go so far, and she wants to know what buyers actually paid in recent deals. So far she has been collecting press releases one at a time.

Claude's Research feature suits this job. Research finds current transaction data across multiple sources. It takes a few minutes, but it delivers a thorough report with verified citations. With financial data connectors enabled (links between Claude and data providers), Claude can also cross-reference her firm's internal knowledge with external market data.

Using Research, she can send a prompt like this, where ARR is annual recurring revenue:

```
Find healthcare SaaS exit transactions in the last 18 months for companies in the $50-100M ARR range. What multiples did they actually achieve? How does our 7.0x exit assumption compare to recent deals, not just public trading multiples?
```